A developer of an architecture advice bot has been editing one setting by hand, rerunning a script and timing it on her phone. A short loop with the Claude API's Python SDK does this comparison in one run. It varies only effort, the setting for how many tokens Claude spends on a response, and it holds the model and prompt fixed.

```python
client = anthropic.Anthropic()
prompt = "Should a team of 6 split its monolith into microservices?"

for effort in ("low", "medium", "high", "xhigh", "max"):
    started = time.monotonic()
    response = client.messages.create(
        model="claude-opus-5-6",
        max_tokens=16000,
        output_config={"effort": effort},
        messages=[{"role": "user", "content": prompt}],
    )
    seconds = time.monotonic() - started
    details = response.usage.output_tokens_details
    thinking = details.thinking_tokens if details else 0
    output = response.usage.output_tokens
    print(f"{effort}: {output} output, {thinking} thinking, {seconds:.1f}s")
```

Each call is timed with `time.monotonic()`, and each printed line gives output tokens, thinking tokens and seconds for one level. Levels that the chosen model lacks come out of the tuple.